**`include_inherited` gives the final, effective settings, right? So my Python policy check can trust it for any channel?**

```python
client = anthropic.Anthropic()

channel = client.beta.organization.claude_tag.slack_channels.retrieve(
    "slch_011CZkZmRt4vNq8sHbYw2KdX",
    include_inherited=True,
)
```

That read combines the channel, workspace and Slack defaults levels, but one case can break your assumption. In a Slack channel shared across Enterprise Grid workspaces, Claude might use only your Slack defaults, the organization-wide values set in claude.ai, whatever the Claude Tag API returns. A response can name the channel or workspace as a value's source while Claude follows the defaults instead. For shared channels, compare the Slack defaults against your policy as well. The API is a beta limited to Claude Enterprise organizations.